The upgrade plan for a bakery's wholesale-ordering assistant is to point every open chat from Claude Sonnet 5.5 at Claude Opus 5.6, shipping a revised tool definition in the same release.

That release can break the open chats by itself. For each `thinking` block sent back to Claude Opus 5.6, the Claude API runs a prefix check that the `system` prompt, `tools`, and earlier messages haven't changed, and blocks from Claude Sonnet 5.5 before the switch are covered. A running conversation might need an edit that the migration calls for, such as a changed tool definition, or it might already contain one. By default the result is a 400 error.

The bakery can finish affected chats on Claude Sonnet 5.5 without the migration changes. As a stopgap that can raise output tokens, it can instead have the API drop failing blocks with the beta `"drop_block"` setting.